**Checklist: three tickets labeled "Claude API performance"**

An on-call engineer inherits three tickets, each tagged as a performance problem. This checklist sorts them using the reasoning of the `/claude-api latency-optimize` workflow.

**Ticket A: "Weekly archive summarization is slow."**
- [ ] Find out whether any person or process is waiting on the result.
- [ ] If nobody waits, say that latency optimization is the wrong goal for this traffic.
- [ ] Reroute the ticket to `/claude-api cost-optimize` and look at Batch Processing.

**Ticket B: "Chat service shows no benefit from prompt caching."**
- [ ] Read the conversation loop and record whether a cache breakpoint is set.
- [ ] Search for code that runs between calls and edits, trims or reorders earlier messages.
- [ ] Repeat the search for `system` and for `tools`.
- [ ] If such code exists, write down where it is and follow up with `/claude-api preserved-thinking-migration`.

**Ticket C: "I suspect our research agent rewrites its history."**
- [ ] Apply the same reading as for Ticket B; a suspicion that earlier turns change calls for the same two checks as a caching complaint.
- [ ] If the loop leaves earlier messages, `system` and `tools` as they were, report exactly that. The `preserved-thinking-migration` subcommand isn't called for in that case.

In this example, Ticket A moved to the cost queue because its output is read days later. Ticket B had a breakpoint, but a helper rewrote `system` before each call, so the engineer noted the helper's location and took up the migration subcommand. Ticket C had a breakpoint too, and its loop only appended new turns, so the engineer closed it with that finding.